**Q: If I hand `/math-proof:siege` a conjecture with three parts, the target is all three parts from the start, correct?**

Correct. In the math-proof plugin's siege skill, the plan brief tells the judge, the sub-agent that directs each round, to write exactly one `[GOAL]` line in the claims ledger in round 1. When the problem fixes the claim to be settled, that goal is the whole claim as posed, all parts.

Open-ended tasks work differently. If you ask it to improve, extend or strengthen a given work, or to find a significant result about something, the judge picks the goal itself in round 1. It must be one precise statement, the most significant result the judge believes the attempt can establish, and it is recorded as OPEN until settled.